**Q: Our Pylon account is on the EU host. I remember the Pylon preset in Claude Tag not working for that. Still true?**

That changed with the Claude Code 2.1.277 release (September 18, 2026). The Pylon credential preset in Claude Tag access bundles was changed so that admins can point it at Pylon's EU host.

Access bundles are part of the Claude Tag admin settings, and credential presets are the service-specific options for a bundle's credentials. Pointing the Pylon preset at the EU host is an admin task, so ask one of your admins to do it if you don't have that role.